In the use-case-triage skill of the privacy-legal plugin, published in Anthropic's claude-for-legal repository, a lawful basis line accompanies the conditions for a PIA REQUIRED or DPIA MANDATORY result when GDPR is in the team's regulatory footprint. PIA means Privacy Impact Assessment and DPIA means data protection impact assessment. Claude is told to fill the line with Consent, Contract, Legitimate Interest or Legal Obligation, or to write "unclear — needs determination in PIA" when the basis is not settled.